An analytics product generates long quarterly reports with Claude. Its developer needs the whole report as one object to save, and nothing has to appear on screen while it is written. With `max_tokens` above 21,333, the Anthropic TypeScript SDK refuses the non-streaming call and throws an `AnthropicError`, because it estimates that the request could run for more than 10 minutes.

Streaming is the recommended way around this error, and it still suits code that only wants the finished result. The developer calls `client.messages.stream()` and then `finalMessage()`, which gives the complete message:

```typescript
const stream = client.messages.stream({
  max_tokens: 32000,
  messages: [{ role: "user", content: "Write the quarterly report." }],
  model: "claude-opus-5-6"
});
const message = await stream.finalMessage();
```

A second streaming option exists for code that needs to read the events itself: pass `stream: true` in the request instead. Either form avoids the long-request error.